**Questions and answers: sending images to Claude Managed Agents**

*Does an agent need a particular model to read images?*
No. Vision, which is Claude's image input, comes with every Claude model. An agent running on `claude-opus-5-6` and one running on `claude-haiku-5-5` can both be given images, so the model can be picked for other reasons.

*Is vision something to switch on for a session?*
It is not. Vision is always on in Claude Managed Agents, exactly as it is always on in the Messages API.

*On which platforms can Managed Agents take images?*
The Claude API, Claude Platform on AWS, and Claude Models on Google Cloud (Anthropic managed) each offer vision through Managed Agents and through the Messages API, for all models. Amazon Bedrock offers it through Managed Agents for all models too, with one restriction.

*What is the restriction on Amazon Bedrock?*
It concerns the image source, meaning the way an image reaches Claude. Three source types exist: base64-encoded data embedded in the request, a URL to an image hosted online, and a `file_id` returned by the Files API. Managed Agents on Amazon Bedrock accepts base64 sources only, so an application that holds a link to a screenshot has to send the encoded image in place of the link.

*Can a URL image be dropped on the other three platforms?*
Yes, if an organization admin has turned off **Allow images and PDFs by URL** on the **Capabilities** page of the Claude Console. The setting is on by default. While it is off, a Managed Agents session continues without any image that has a `url` source, and base64 and `file_id` sources keep working.